**Q: Claude Sonnet 5.6 has the same tokenizer as Claude Sonnet 5.5, so my token counts will match exactly. Can I skip re-measuring?**

Measure anyway. You're right about the tokenizer: Claude Sonnet 5.6 shares it with Claude Sonnet 5.5, Claude Sonnet 5 and Claude Haiku 5.5. Total usage can still shift, because the number of tokens that the API adds for your system prompt and tools can differ on Claude Sonnet 5.6. Counting only the text of your messages would miss that difference. Run a few complete requests, system prompt and tools included, on both your current model and Claude Sonnet 5.6, then compare the token usage.